Why does a setting read by her script still have quotation marks around it? Leila, a freelance web developer writing her first Claude Code plugin, stored a value with spaces in `.claude/my-plugin.local.md` and got the quotes back along with the text. The parsing reference in the plugin-settings skill of Anthropic's plugin-dev toolkit shows two forms for reading a string field. Both work on `$FRONTMATTER`, a variable holding the YAML lines between the file's `---` markers.

```bash
# Simple value
VALUE=$(echo "$FRONTMATTER" | grep '^field_name:' | sed 's/field_name: *//')

# Quoted value (removes surrounding quotes)
VALUE=$(echo "$FRONTMATTER" | grep '^field_name:' | sed 's/field_name: *//' | sed 's/^"\(.*\)"$/\1/')
```

`grep` finds the line that starts with the field name, and the first `sed` removes the name and colon. Leila needs the second form, whose extra `sed` step strips the surrounding double quotes.